Front-desk software for a dental practice operates under HIPAA and uses Claude to schedule cleaning reminders. Its `schedule_reminder` function crashes whenever a required field is missing, so the developer wants enforced arguments but isn't sure the option is open to a product that handles patient data.

It is open. Strict tool use on the Claude API is HIPAA eligible. Adding `strict: true` to the tool definition makes Claude's tool inputs follow the JSON Schema, with type-safe parameters guaranteed when the stop reason is `tool_use`.

The eligibility comes with a firm condition: protected health information (PHI) must not be included in tool schema definitions. The `input_schema` for `schedule_reminder` can describe a generic `patient_name` string and a `reminder_date`, but it must not spell out any actual patient's details. Those details belong in the prompts and responses, where HIPAA safeguards protect them.